**Questions and answers: what can I ask Claude through the Medidata connector?**

The Medidata connector links Claude to the Medidata clinical trial platform through two services. Site Ranking ranks trial sites by predicted enrollment rate, and Platform Help answers questions about Medidata products.

*Can Claude tell me where the best-ranked sites are?*
Yes, with Site Ranking. You can ask for the physical address of the top-performing sites in an indication, for the sites located in your countries of interest, or for the number of top sites per country or region. These requests need a subscription to Medidata's Intelligent Trials/Study Feasibility application, with subscription access that matches the query.

*Can I ask about what a site is equipped to do?*
You can ask Claude to research that. For example, you can request the sites that have advanced neuroimaging equipment like tau PET and can perform lumbar punctures.

*I have no Study Feasibility subscription. Is the connector still useful?*
Any Medidata platform user can use Platform Help. It lets Claude consult the product documentation and FAQs in Medidata's Knowledge Hub.

*Which product questions suit Platform Help?*
How-to and release questions both work. You might ask how a derived dataset is created in Data Connect, how edit checks are configured for Rave EDC, or when Clinical Data Studio was last released and which features that release included.

*Can the answer take our own procedures into account?*
Information from Platform Help can be integrated with your internal documents and policies. A sample request is, "We need to import external lab data into Data Connect. How do I do this and ensure alignment with our SOPs?" SOPs are standard operating procedures.